**Why a custom role is missing from a user record**

A custom role-based access control (RBAC) role will not show up in the role field of a user record from the Claude Compliance API's List organization users endpoint. Custom assignments are returned by List roles and are independent of what that record holds. The record carries only the built-in membership level for that organization, which is `user`, `developer`, `claude_code_user`, `billing`, `managed`, `membership_admin`, `admin`, `owner`, or `primary_owner`. The field holding it is `organization_role`.